**What happens if the server behind my Claude Code HTTP hook is down or returns a 500? I assumed the tool call would be held.**

By default it isn't. Except on events with their own failure contract, such as `WorktreeCreate`, a non-2xx status or a connection failure is a non-blocking error, and a timeout cancels the hook. After a non-blocking error the action goes ahead, unless the hook is one whose failure blocks the action.

To block the action when the request fails or returns a non-2xx status, add this field to the HTTP hook (Claude Code v2.1.295 or later):

```json
"onFailure": "block"
```

The field has no effect on `Stop`, `SubagentStop`, `TaskCompleted`, and `TeammateIdle` hooks.